Overnight, a dependency-upgrade agent built on Claude Managed Agents went quiet halfway through a repository. The scheduler saw the session stop working, assumed that the job had finished, and moved to the next repository with the upgrade incomplete.

An idle session doesn't prove that the work is done. In Managed Agents, a refusal, which happens when a safety classifier declines a request, ends the agent's turn, and the session goes idle.

The way to tell is to inspect the idle event. The turn should be treated as refused when the event's `stop_reason` or its `stop_details` has the type `refusal`. Either field is enough, so the scheduler needs to check both instead of relying on one. With that check in place, it can flag the repository as refused and unfinished instead of marking it complete.